**Q: Which foods and drinks does the NIH-FDA template's sample wording tell participants to avoid until the last dose, and for how long beforehand?**

The example text in Section 5.3 Lifestyle Considerations asks participants to refrain from red wine, Seville oranges, grapefruit or grapefruit juice. A bracketed optional addition lists pomelos, exotic citrus fruits, grapefruit hybrids or fruit juices. The restriction runs from "[X days]" before the start of the study intervention until after the final dose, so the protocol writer supplies the number of days. This wording comes from the NIH-FDA Phase 2/3 clinical trial protocol template in the clinical-trial-protocol skill of Anthropic's anthropics/healthcare repository, and it is provided as a guide to customize as needed.